A market analyst named Yuki wants her agent to keep fetching pages from across the web, except for one advertising host whose pages she finds useless for her reports.

Her agent is an `anthropic_beta_bedrock_agent`, a Managed Agents agent on Amazon Bedrock defined through the Anthropic Terraform provider, which is in public beta. The `web_fetch` config of that resource has a `blocked_domains` attribute, a List of String. The tool never fetches a URL whose host is a listed domain or a subdomain of one, so a single entry for `ads.example.com` also excludes hosts beneath it. Yuki has to choose between list styles: `blocked_domains` cannot be combined with `allowed_domains`, which restricts fetching to named hosts.

```terraform
tools = [{
  agent_toolset_20260401 = {
    configs = [{
      web_fetch = { blocked_domains = ["ads.example.com"] }
    }]
  }
}]
```